**Q: New to agents here. Aren't skills basically the same thing as agent memory? Both seem to store what the agent has learned.**

They differ, and the Warp team, which builds self-improving agents on the Claude Platform, warns specifically against conflating them. Skills are procedural and stable. They describe "how to do X," they are run-agnostic, meaning not tied to any one run, and they are changed deliberately. Memory is auto-written by the agent at inference time and never stops changing. Warp's loop shows the deliberate side: an improver agent proposes an edit to a skill file, and the edit takes effect once a human has reviewed and merged the PR.